**Reference card: Claude's memory tool by cloud vendor**

*What it is.* The memory tool is a stable, client-side tool. Claude requests operations on files under `/memories`, the application performs them, and the files carry information from one conversation to the next.

*The rule.* A single support entry applies everywhere the tool is offered: the API is the Messages API, the status is Available, and the models are all models. There is no separate row to look up for a given vendor.

**Anthropic**
- Claude API: covered by that entry.

**Amazon**
- Amazon Bedrock, Amazon Bedrock (bedrock-runtime) and Claude Platform on AWS are three distinct platform names with identical memory tool support. A team on bedrock-runtime can use the tool through the Messages API with all models, exactly as a team on either of the other two can.

**Google**
- Claude Models on Google Cloud comes in an Anthropic managed form and a Google managed form. The memory tool is Available in each, on the Messages API, with no model left out.

**Microsoft**
- Microsoft Foundry carries the same listing as the Google Cloud forms: Available, Messages API, all models.

*Data handling, a separate matter from platform support.*
- HIPAA: the tool is eligible when it is used as the `memory` tool on `/v1/messages`.
- Zero data retention: the tool is eligible, and restrictions apply to the group of models called Covered Models.